**Three orgs linked in the Verification Portal, one of them on a cloud platform. Which one signs?**

*I'm trying to work out where the Platform Zero Data Retention terms get accepted and how far that reaches.*

Pick one of the linked organizations that's on the Claude API and accept the terms there, a single time. The acceptance extends to each linked organization that meets two conditions: it isn't HIPAA-ready, and it's set to **Customer use**. An organization that fails either condition isn't covered by that acceptance. For the one on the cloud platform, have your Anthropic account team check the **Customer use** setting. Also plan how you'll separate eligible traffic first, because accepting too early can give zero data retention (ZDR) to end customers who aren't eligible.